**How to ask a person before a Claude tool call runs (Go, manual loop)**

Requiring approval before a tool call is one of the cases for writing the loop yourself with the Anthropic Go SDK on the Claude Messages API. If you already use the beta tool runner, gate approvals in the tool's handler instead. For a manual loop, follow these steps after appending the response to the history.

**Step 1: show Claude's text.** Walk `resp.Content` on every response. Each item is a `ContentBlockUnion`, a flattened struct, so assert on `block.AsAny()` to reach the variant. Since this walk precedes all stop-reason checks, text from paused and final responses is displayed too.

```go
for _, block := range resp.Content {
    if text, ok := block.AsAny().(anthropic.TextBlock); ok {
        fmt.Println(text.Text)
    }
}
```

**Step 2: confirm the stop reason.** After handling `anthropic.StopReasonPauseTurn`, leave the loop unless the reason is `anthropic.StopReasonToolUse`. Under another stop reason the tool call may be cut off, and nobody should be asked to approve half a call.

```go
if resp.StopReason != anthropic.StopReasonToolUse {
    break
}
```

**Step 3: walk the content again and decode the arguments.** This second pass looks for `anthropic.ToolUseBlock`. `block.Input` holds a `json.RawMessage` rather than parsed fields, so unmarshal the raw JSON into a struct whose tags match the schema's property names. The example assumes a tool with integer properties `a` and `b`.

```go
for _, block := range resp.Content {
    switch variant := block.AsAny().(type) {
    case anthropic.ToolUseBlock:
        var in struct {
            A int `json:"a"`
            B int `json:"b"`
        }
        if err := json.Unmarshal([]byte(variant.JSON.Input.Raw()), &in); err != nil {
            log.Fatal(err)
        }
        fmt.Printf("Run the tool with a=%d, b=%d?\n", in.A, in.B)
        // read the answer, then execute only if approved
    }
}
```

**Step 4: execute.** Your application reads the person's answer and runs the tool only after a yes.